Slow replies, unnecessary token spending, overthinking and extra tasks that nobody assigned can all share one cause in Claude Code. The signs tend to appear as a pattern, and an individual prompt may look normal. They arise because the model matches the difficulty signal it is given and handles the job as if it were that hard. The signal comes from the effort level, which controls how hard the model works and in this case is higher than the task needs.